**Timeline: Parts 2 through 4 of the law-student cold-start interview**

After its opening questions about role, connectors and current classes, the `/law-student:cold-start-interview` skill in Anthropic's claude-for-legal law-student plugin proceeds in this order.

**Part 2, "How you learn" (about 2 minutes).** The student sets a default style. Under drill-me, the skill has Claude pose questions, push back and keep the answer to itself, in Socratic fashion. Under explain-to-me, a clear explanation comes first and questions to check understanding follow. The student may switch for any single session.

**Part 3 (about 1 minute).** The student reports easy subjects, hard subjects and the one that keeps getting avoided.

**Part 4 opens, "Materials" (3-5 minutes).** A single request comes first, beginning "Paste or link anything you've got."

**Part 4, the walk-through.** Four categories follow in turn. Outlines cover past outlines, flashcard decks and outlining style. Graded work covers graded essays, old papers and graded midterms or practice exams. Exam prep materials cover old exams, syllabi, casebooks, MBE question sets with explanations and bar prep outlines. Class specifics cover a professor's stated emphases and trusted study group outputs.

**Part 4 closes.** If the student shared no outlines, the skill tells Claude to offer a starter outline skeleton for the most-avoided subject, written in the format the student described. The student can edit it, and it seeds the outline builder for later runs.

**Afterward.** These seed documents inform four skills: `/law-student:outline-builder` learns format and depth, `/law-student:exam-forecast` learns professor patterns from past exams, `/law-student:legal-writing` learns writing voice from graded essays, and `/law-student:irac-practice` learns feedback patterns.